A developer on a real estate listings platform lets his checker demand a signature from every key the server hands back. He wonders whether the server's list should decide which signatures on Anthropic's access records count.

It should not. For the Access Transparency transparency log (beta, read through the Compliance API), the keys required on a checkpoint, the signed statement committing to all entries, come from Anthropic's Published key fingerprints table. They are the keys it lists as signing on the date of the fetch, whatever the verifier key set contains.

Three adjustments apply. The verifier leaves out any key whose algorithm it does not support. Before February 12, 2027, it also leaves out the ML-DSA-65 key. On the switch date of a planned key rotation, it requires either the old ECDSA key or the new one, whichever the checkpoint names.